Anthropic's "Building Effective AI Agents" guide, in its chapter on common architecture patterns, names three implementation variations of collaborative multi-agent systems: group chat orchestration, event-driven coordination and blackboard architectures. A collaborative system is one in which specialized AI agents interact peer to peer and coordination emerges from their interactions instead of being imposed by a central authority. According to the guide, the three variations differ in how the agents coordinate and how they share context.